Migrating to Claude Models on Google Cloud (Google managed) from Claude Models on Google Cloud (Anthropic managed) involves checks at the start, middle, and end. First, confirm that your project and the identity making the calls meet the access requirements. Along the way, compare the features your code uses with the list of unsupported ones. At the end, send a test request to confirm the setup works, then run your own code. Read about the rate limits, which Google Cloud manages, before moving production traffic.